**Four plausible shortcuts that break threshold compaction**

Each entry concerns threshold compaction, the beta Messages API feature enabled by the `compact_20260112` edit and the `compact-2026-01-12` header. It returns its summary of older context in a `compaction` block.

**Branching on the stop reason.** The condition `stop_reason == "compaction"` looks natural, yet a blocked summary arrives with `"refusal"` and slips past it. Scan `response.content` for a block whose `type` is `"compaction"`.

**Sizing `max_tokens` for the reply only.** The summary falls under that cap too. Anthropic's examples use `max_tokens=16000` to leave space for a long one.

**Always trimming to three messages.** Anthropic's keep-recent-turns example puts the previous exchange and the current user message after `{"role": "assistant", "content": [compaction_block]}`. With async tools, that trim is wrong when a call was still running at the block, or when a kept message contains a `tool_result` answering a call from before the kept messages. In those cases, hold on to the original list, append the response and continue.

**Reinserting assistant turns with no plan for their thinking blocks.** Choose one of two treatments. Application code can filter out `thinking` and `redacted_thinking` blocks. Or the API can drop them when the thinking block binding settings contain `prefix_mismatch_behavior` set to `"drop_block"` and the request sends the `thinking-binding-controls-2026-08-01` beta header. Java and PHP developers write the name as `prefixMismatchBehavior`, while C# and Go use `PrefixMismatchBehavior`. For Claude Sonnet 5.5 and Claude Haiku 5.5, the API treatment requires `thinking: {"type": "adaptive"}`; with another thinking setting, filter in code.